**Q: How long did Anthropic's stopgap fixes to its test selection service hold up?**

Each lasted less time than the one before. Anthropic's test impact analysis service, which picks the tests that run on each code change, received three quick fixes before it was redesigned. According to Sachin Malhotra's September 2026 article, they held as follows:

- A bigger machine, with double the cores, lasted 70 days.
- Sharding, which gave each package's state its own worker, lasted 29 days.
- Daily restarts lasted less than a day.

After the third patch, the team rebuilt the service around an in-memory data store with stateless workers.